**`ANTHROPIC_FOUNDRY_API_KEY` as the switch between two sign-in methods**

`ANTHROPIC_FOUNDRY_API_KEY`, by being set or unset in the environment, determines how a self-hosted Claude Managed Agents server authenticates to Microsoft Foundry. When it's set, the server uses that Foundry API key. When it's unset, the server gets a Microsoft Entra ID token. To set it in the Compose stack, pass the variable to the server. On Kubernetes, put it in the `cma-server-upstream` Secret, whose name differs if your server values file contains `earlierNames: true`.